**Staying silent until the widget knows its own key**

A sibling's broadcast can reach an MCP App widget before that widget has received its own election key from the server's tool result. Answering then would put an undefined key into the supersession election, in which copies in a Claude conversation determine the newest one. The widget therefore discards inbound `BroadcastChannel` traffic until the key is set, and it also skips empty messages and those carrying its own ID. Two TypeScript lines at the top of `channel.onmessage` do this, the second testing the flag `keyFinalized`:

```ts
if (!msg || msg.instanceId === instanceId) return;
if (!keyFinalized) return;
```